`AccessToken: "xoxp-..."` belongs to creating an MCP OAuth credential in a Claude Managed Agents vault, and `AccessToken: anthropic.String("xoxp-new-...")` belongs to rotating one. `RefreshToken` changes form the same way. The field names match, but the Go SDK's beta API defines separate types for the two operations at all three levels:

- Auth union: `BetaVaultCredentialNewParamsAuthUnion` on create, `BetaVaultCredentialUpdateParamsAuthUnion` on update.
- OAuth params: `BetaManagedAgentsMCPOAuthCreateParams` on create, `BetaManagedAgentsMCPOAuthUpdateParams` on update.
- Refresh params: `BetaManagedAgentsMCPOAuthRefreshParams` on create, `BetaManagedAgentsMCPOAuthRefreshUpdateParams` on update.